**Handover note: our Messages-format gateway for self-hosted Claude Managed Agents**

You're inheriting a self-hosted Claude Managed Agents server whose model calls go to our model gateway, the service we run in place of calling the Claude API directly. The gateway accepts Claude API requests but uses its own model names, so we run the `gateway` provider with the `anthropic-messages` format.

```yaml
inference:
  provider: gateway
  gateway:
    url: "https://llm-gateway.example.com/v1/messages"
    format: anthropic-messages
    # Quote every model_map value.
    model_map:
      claude-opus-5-6: "corp-claude-opus"
      claude-sonnet-5: "corp-claude-sonnet"
  credentials:
    supplier: env
    env: { var: LLM_GATEWAY_KEY }
    send_as: { header: x-api-key }
```

**The URL.** It's the complete address of the gateway's Messages route. Don't add `{model}`, because this format's `url` has none.

**The key.** Our gateway takes one long-lived key. The settings name `LLM_GATEWAY_KEY`, the environment variable holding it, and must never contain the value. `send_as` chooses the header. Removing that line switches the server to `Authorization: Bearer <key>`.

**How the variable arrives.** We run the Docker Compose stack, where we pass the variable to the server ourselves. After a move to Kubernetes, the key would go in the `cma-server-upstream` Secret (named differently when the server values file has `earlierNames: true`), and the server chart would pass the variable to the servers.

**Still open.** We want models to keep their earlier thinking. That depends on the gateway forwarding the entire `anthropic-beta` header and the `thinking.block_binding` request field. Verify both first, since turns can fail without them. Setting `inference.thinking_binding` to `true` is the second step.